Some jobs in a subtitle-translation queue arrive with instructions and others arrive blank. The developer wrote two branches for opening the agent conversation, one passing the instructions and one leaving the field out, because he feared an empty list would break the call.

One branch is enough in Claude Managed Agents (beta). The `initial_events` field, which seeds a session (an agent instance within an environment) at creation, is optional, and an empty list is equivalent to omitting it. In Python:

```python
events = [
    {"type": "user.message", "content": [{"type": "text", "text": text}]}
    for text in instructions
]
session = client.beta.sessions.create(
    agent=agent.id,
    environment_id=environment.id,
    initial_events=events,
)
```

The outcomes still differ. Only a non-empty list starts the agent loop at creation and puts the session in the `running` status. For a blank job, the queue sends a user event afterwards to start work.